**Q: Our code uses the `AnthropicBedrock` client, while a new service wants the Messages API through Bedrock. Which Bedrock option goes with which?**

Amazon Bedrock has two paths to Claude, and your two codebases land on different ones. The existing code belongs to Claude on Amazon Bedrock (`bedrock-runtime`), the path for SDK clients such as `AnthropicBedrock` and for the `InvokeModel` and `Converse` APIs. The new service belongs to Claude in Amazon Bedrock (`bedrock-mantle`), which serves the Messages API at `/anthropic/v1/messages`.

Because the product names differ only by "in" and "on", the identifiers `bedrock-mantle` and `bedrock-runtime` are the clearer labels. On both paths, your code authenticates with the cloud platform's own credentials.